Deciding who can receive agent tokens from a self-hosted Claude Managed Agents server comes down to a list of receivers. You describe a receiver with an `audience` URL, then list the URL prefixes of its MCP servers under `urls`. No environment variable can carry this list, so it must be written in the server's YAML settings file, under the key `agent_identity.direct.audiences`.